A bootstrap server is one way to configure Claude Desktop on 3P for Claude Platform on AWS, and some keys it supplies require user consent. They include the keys for **Workspace ID**, the **AWS SSO** fields (start URL, region, account ID and role name), **AWS profile name**, **AWS config directory**, **AWS CLI path**, and both helper paths, **Helper script** and **Helper script (Windows)**.